An S3 location mounted at `/mnt/outputs` with `read_write` access and flagged as an output is attached to the sample Managed Agents session on Amazon Bedrock. Those three properties are recorded in `mount_path`, `mount_as` and `is_output` (`true`), and the location itself in `s3_uri` and `region`. The record also has `description`, `instructions`, `created_at`, `updated_at` and an `id` that begins with `sesrsc_` in the sample. It is an `s3_mount` resource, listed in the `resources` array of the example response from Get Session (Amazon Bedrock), a beta Claude API endpoint.